**What still passes through a split of reading and acting**

Untrusted text can still reach an agent that has no web tools. In a Claude Managed Agents (beta) multiagent session, a web-reading agent (the fetcher) reports to the coordinating agent (the lead), which may include that page text in the task it gives the agent that writes files, runs commands or changes records (the writer). Information can travel outward as well, since the fetcher can send some of what it reads to sites allowed for `web_fetch` or place it in search queries that go to the search provider. Because page text can reach the writer, its tools should keep a `permission_policy` of `auto` or `always_ask`.